Running both ktfmt and detekt on the Anthropic SDK for Java takes a single command. Someone working on a custom detekt rule in the `anthropic-java-detekt-rules` module, which covers the SDK's "Kotlin source, Java callers" conventions, can invoke the two tools together while iterating. In the anthropics/anthropic-sdk-java repository, the script that does this is `./scripts/lint`:

```bash
./scripts/lint
```